**Scheduled task notifications in Claude Code on the web**

Scheduled task notifications in Claude Code on the web covered one more case after version 2.1.353, released December 18, 2026. Users could also be told when a run started but then failed, with usage limits set aside as an exception. The notice usually came once, until a run worked again.